**Replacing the folder without setting a time limit**

Olumide runs a research server and wants no time limit on the Claude Code work that Claude Desktop's SSH remote sessions start there. He is replacing the host's settings folder, `/etc/claude-desktop-ssh`, after the card `Couldn't start Claude Code on <host>` appeared. The commands that built the replacement folder, `/etc/claude-desktop-ssh.new`, wrote a `settings.json` holding `{"unattendedLimitMinutes": 60}`, and he wonders what number would mean "none".

He doesn't need a number. For no limit, he deletes the new file, as root in a terminal on the host:

```bash
rm -f /etc/claude-desktop-ssh.new/settings.json
```

The path contains `.new`, so the command belongs after the new folder is made and before it is swapped in for `/etc/claude-desktop-ssh`. The warning about lost turns applies to the whole repair, and he reads it first.